Helena leads a platform team that ships an internal Claude Code plugin with a deployment tool. She wants every engineer's session to show that tool exactly as her team described it, even if an engineer installs a plugin that hides or rewrites tools.

Claude Code's built-in sec-default mod handles this at the `tool.list` and `tool.offer` events for registered tools. It reads the tool entry's `registeredBy` field. If that field names a plugin in the organization's `prepend` or `append` tier (the tiers above and below the user tier that holds personally installed plugins), or a plugin whose id the managed `enabledPlugins` setting turns on, the tool is listed as the organization's tiers listed it, whatever its name. A person's plugin cannot remove or reword it.

When a registered tool is listed by its name alone, sec-default decides whether it belongs to the organization from the pattern `mcp__<plugin>__<tool>`.